**Setup created our CA, so I assumed any Claude Enterprise MCP tunnel in our organization would accept it once I fix the ID. Wrong?**

Wrong, unless the install qualifies to skip the credentials steps. A certificate authority (CA) that the setup component created needs two things on the correct tunnel: room under the tunnel maximums and a setup token.

For room, an Owner opens the correct tunnel's page and looks under **Certificates**. If two other CAs there aren't revoked, revoke an unused certificate on that tunnel. Next, ask the Owner for a setup token for the correct tunnel. On Helm, that token is stored in the Secret `tunnel-setup`.